A Claude Code plugin that has to run on other people's machines needs paths built from `${CLAUDE_PLUGIN_ROOT}`, the environment variable for references within a plugin, and no hardcoded locations. It also needs testing on three systems (macOS, Linux and Windows), a written list of the tools and versions it depends on, and bash or Python code that avoids system-specific features. These four habits make up the portability advice in the plugin-structure skill, which Anthropic publishes in the plugin-dev plugin of its claude-plugins-official repository.

```bash
source "${CLAUDE_PLUGIN_ROOT}/lib/common.sh"
```